`chat_cowork_unified_metrics.chat.distinct_conversation_connector_used_count` appears in Get Connector Usage results (`GET /v1/organizations/analytics/connectors`, Claude Enterprise plan). It is the same measure as `chat_metrics.distinct_conversation_connector_used_count`, the number of distinct conversations in which the connector was used, but for activity recorded while members had Chat and Cowork unified (Cowork's features inside claude.ai chat) turned on. In date-range mode, set with `starting_date` and `ending_date`, the value is approximate, with a typical error under 2%. It is null on aggregated rows where a distinct count cannot be computed.